**Half our developers work from home. What happens to them if we turn on the IP allowlist?**

We use Claude Managed Agents, and I assumed the list only affects our production workspace.

**Answer:** IP allowlisting (beta) applies to your entire organization. Any address missing from the list loses access to the covered endpoints and to the Claude Console. Home and mobile addresses are a particular hazard because they can change without notice.

To avoid a lockout, first gather the public IPv4 and IPv6 addresses or ranges that traffic leaves from, for every network that your organization uses. Then have an organization admin add all of them before saving the allowlist. For Managed Agents (beta), the feature works only on the first-party Claude API.